**How to get through unfamiliar setup screens with Claude: the Respiro founder's method**

Kostiantyn Vlasenko built the iOS stress management app Respiro for the Built With Opus 4.6 Claude Code Hackathon. He had never navigated the Apple Developer Program before, and he used Claude to guide him through it step by step. These steps reconstruct the method he described in Anthropic's May 1, 2026 profile.

1. **Take a screenshot when stuck.** "When I got stuck, I could just take a screenshot and ask Claude, 'Hey, what should I press here?'" Vlasenko said.
2. **Let Claude read the screen and give directions.** Vlasenko considered Claude's vision capabilities its most under-appreciated feature. He sent screenshots for analysis, and Claude told him what it saw. He used this when he had to create an API token on Meta and was getting lost in the interface.
3. **Repeat the approach for third-party services.** He set up Sentry for logging and Amplitude for analytics the same way, telling Claude once he had completed the sign-in.
4. **Refine the prompt if the first attempt misses.** In Vlasenko's estimate, Claude got these setups right on the first try 99 percent of the time. For the other one percent, he said he needed to refine his first prompt and give more clarity, and he got the results he wanted within a few more tries.

The Amplitude setup extended past the minimum. Claude went beyond integrating Amplitude's basic SDK (software development kit) and set up full user funnels, retention metrics and tracking of daily and monthly active users. Claude also supported Respiro's marketing content by writing Vlasenko's blog posts and helping him create TikToks.